**Q: I'm new to this. Someone forked our repo and opened a pull request, and the Claude Security job failed. Is that a bug?**

That is the default behavior. The Claude Security GitHub Actions job fails for any pull request whose branch lives in another repository, and a fork is the common example. The reason is trust. The author of such a pull request needs no push rights to your repository, yet could steer the scan into running the branch's code and spending your model credential, such as the Claude API key that the workflow uses. The plugin's CI guide calls these "external branches", and it also says not to skip the job for them, since a skipped job counts as passing.